While debugging a travel-planning agent, Priya cannot tell which web lookups Claude asked for itself and which were triggered by code running on the server. She has been guessing from the order of log lines. The beta Claude Messages API has a field that records this: both the `web_search_tool_result` and the `web_fetch_tool_result` input blocks accept an optional `caller`, in one of three forms.

`BetaDirectCaller` marks an invocation directly from the model:

```json
{"type": "direct"}
```

`BetaServerToolCaller` marks an invocation generated by a server-side tool, and its `tool_id` begins with `srvtoolu_`:

```json
{"type": "code_execution_20250825", "tool_id": "srvtoolu_abc123"}
```

`BetaServerToolCaller20260120` has the type `code_execution_20260120` and also carries a `tool_id` string. Since `caller` is optional on both result blocks, Priya's log viewer also has to cope with results that have none.